**What does Claude Desktop fetch from `downloads.claude.ai`?**

*Asked by someone reviewing an allowlist:* We push app updates ourselves, so I'm wondering whether this host can come off the list for our Cowork HIPAA setup.

Keep it. App updates are only one of three things Claude Desktop gets from `downloads.claude.ai`. The host also supplies the virtual machine image that Cowork runs shell commands in, and the Claude Code binary. Setting up Cowork (local mode), which is Cowork running as a local session in Claude Desktop, under the HIPAA configuration on Claude Enterprise depends on this host, together with `claude.ai` and `api.anthropic.com`. Claude Desktop reaches it over HTTPS on port 443, so allow it through your proxy and firewall.